**How Skill files travel in a Claude API request**

To get a Skill's files to the Claude API, the caller encodes the request body as multipart form-data and marks it with the header `Content-Type: multipart/form-data`. The uploaded files go into a form field that accepts an array of files. On the Create Skill endpoint (`POST /v1/skills`), that field is named `files[]`, and curl fills it with the `-F` option:

```bash
-H 'Content-Type: multipart/form-data' \
-F 'files[]=@/path/to/file'
```